**Does the Spark plugin use one global permission setting for everything I connect?**

No, permissions are set individually. In the Spark plugin, each account and each shared inbox has its own access level, and there are three to choose from: read-only, triage or send. You configure them in Spark Desktop > Settings > AI Agents. One account could stay read-only while a shared inbox is set to triage and another account is set to send. Claude's write and send abilities are available only where you have enabled them.